**Can I flip a whole tenant to the ZDR workspace?**

*Experienced developer:* My router picks a Claude API workspace per tenant. Anthropic approved a tenant for zero data retention (ZDR), and its user profile shows `data_retention_exemption` as `active`. Its staff use our product, and it also exposes Claude to its own customers. One switch for all of it?

*Answer:* No, this tenant needs split routing. When an approved end customer serves Claude to its own customers, only its internal use gets ZDR. Send the staff's internal requests through your workspace with ZDR, and keep the requests that serve its customers in your workspace with 30-day retention. Your router has to tell the two apart itself, because a request through the wrong workspace returns no error.